**I went to open the Claude Science desktop app and heard it's gone. Is there a new version to download, and what happens to my old work?**

The standalone Claude Science desktop app has closed. Claude Science has moved into Claude, and you now turn it on there instead of running a separate app.

If you used the desktop app before, you can bring your earlier work over by adding it to Claude at https://claude.ai/move-claude-science. Some things behave differently after the move. Projects you add from the app can be shared with teammates on Team and Enterprise plans, and Specialists come over as plugins. Chats added from the app can't be shared through a chat's **Share** button. There is also a migration FAQ for people who used the app.